**One server, very different customers**

Lucía designs a Model Context Protocol (MCP) integration for a farm-equipment vendor and hopes to pick one way to alert all agents. One backend is serverless, some dealers run clients behind an office router, and technicians carry battery-powered tablets.

SEP-3415 (created 2026-10-05) gives the MCP Events extension three delivery modes because any single mechanism strands at least one kind of deployment:

- A stateless or serverless server cannot hold a connection per subscriber.
- A client behind NAT has no public endpoint to receive a callback.
- A battery- or cost-sensitive client should not poll.

The modes are poll (`events/poll`), push (`events/stream`) and webhook (`events/subscribe`), advertised per event type, with none mandatory. On protocol revision `2026-07-28` and later, Lucía can advertise the modes each backend can support and let each client use one that suits it.